**Giving Claude for Desktop the project folder of an MCP server**

Claude for Desktop needs the full, absolute location of a project folder to launch a Model Context Protocol (MCP) server such as the Ruby weather example there. From inside the folder, `cd` in Windows Command Prompt or `pwd` on macOS and Linux shows that location. Windows users must write it in JSON with forward slashes or doubled backslashes, as in `"C:\\ABSOLUTE\\PATH\\TO\\PARENT\\FOLDER\\weather"`. The value goes into the server's `cwd` field in `claude_desktop_config.json`, shown here for macOS/Linux:

```json
"cwd": "/ABSOLUTE/PATH/TO/PARENT/FOLDER/weather"
```